To speed up responses, a backend developer put all customers' documents into one shared search index and let the agent keep a common store of notes. In testing, a detail from one client's files appeared in another client's results. His product is a Constrained Offering approved through Anthropic's Cyber Verification Program.

That design breaks the tenant isolation rule in the Anthropic Cyber Defender Program Requirements (version 1.0, effective November 16, 2026). Each Approved End Customer's Inputs, Outputs, files, artifacts and model context must be logically isolated from those of every other. Model context includes any session, memory, cache, retrieval index, and tool or agent state used with a Program Model. The test has two parts: one customer's data or activity must not reach a Program Model invocation made for another customer, and must not affect any Output or deliverable provided to another. He must isolate both index and notes per customer.